**Letting a product manager try image prompts before we build anything**

*Our PM wants to see how Claude handles screenshots of our dashboard before engineering spends time on an integration. Is there somewhere she can test that, and is image input solid enough to build on later?*

She has two places to try it without code. At claude.ai, she can upload a screenshot the way she would upload any file, or drag it straight into the chat window. In the Playground inside the Claude Console, she can add images to any **User** message block.

The third route is an API request, which is what engineering would use for the integration. The capability is called vision, meaning you send images to Claude, and it is a stable feature.